**Q: Okay, so beyond the editing, export, multicam and transcript stuff, I'm curious whether Eddie AI's tool list has anything else tucked in there?**

It does. Four more names appear among the tools in the Eddie AI plugin's Claude marketplace listing:

- `detect_beats`
- `find_stock_broll`
- `build_document`
- `create_recipe`

The names refer to beat detection, finding stock B-roll (supporting cutaway footage), building a document and creating a recipe, and the listing gives them by name only. They sit next to tools such as `add_music_track` and `add_brolls` in the same list. Eddie AI is the plugin that, by its listing's description, turns hours of interview footage into a cut.